**Q: Events in our Zoom Meeting SDK Electron app behave randomly. A teammate insists that means the backend signature is bad. Is he right?**

Not according to the Meeting SDK Electron runbook in the partner-built Zoom plugin, which lives in Anthropic's knowledge-work-plugins repository. Its fast decision tree links random event behavior to listeners that were attached multiple times or detached too early. Backend signature claims appear under a different symptom, 401 or signature errors. Review where your app adds and removes each listener. The runbook places handler registration in the first lifecycle step, alongside SDK initialization, and places the removal of listeners and subscriptions during component or app teardown.